"Pause agents automatically" names the rule behind repeat pauses in risk detection on a self-hosted Claude Managed Agents server. Resuming a paused agent doesn't change whether the agent meets that rule. While it still does, the next risk detection check can pause it again. Only an administrator can resume an agent that risk detection paused, so the administrator who resumes it should expect that the pause can return.